# A conversation before cleaning up tunnel certificates on Docker Compose

Two engineers operate a Claude Enterprise MCP tunnel. Its tunnel stack runs as two Docker Compose installs, neither using its own server certificate, and they want an old certificate authority (CA) removed.

**Priya:** I think the old CA is unused. Who takes it off?

**Marco:** We ask an Owner or the Primary Owner to revoke it. First we print the CA fingerprint for each install, so we know what each one really uses.

**Priya:** What happens if we guess wrong?

**Marco:** Requests through any install still on that CA fail immediately. They keep failing until an Owner adds the CA again or we replace it on that install.

**Priya:** The main install is on release 3.0.0. What do I run?

**Marco:** Go to the deployment directory and run this:

```bash
sudo cat data/ca.crt | openssl x509 -noout -fingerprint -sha256 | cut -d= -f2 | tr -d : | tr A-F a-f
```

**Priya:** We added two hosts to that install. Any of them will do?

**Marco:** No. When hosts were added, it has to be the first host.

**Priya:** The second install is still on a release older than 3.0.0. Same command?

**Marco:** Not for that one. The command is for 3.0.0 or later. On an older release, our Anthropic account team gives us the fingerprint, and we revoke no certificate until they do.

**Priya:** So the request to the Owner waits.

**Marco:** Yes. You print the fingerprint on the main install's first host, I write to the account team about the older install, and we compare both values with the CAs under **Certificates** on the tunnel's page before asking for the revocation.